Leila runs platform tooling at a retailer and needs each Claude tool definition flattened into a string that can be searched by meaning. Her first draft used only the tool name, which dropped the detail in descriptions and parameters. The `tool_to_text` function in the Claude Cookbook's Python recipe "Tool search with embeddings" combines all three:

```python
def tool_to_text(tool: dict[str, Any]) -> str:
    text_parts = [
        f"Tool: {tool['name']}",
        f"Description: {tool['description']}",
    ]
    if "input_schema" in tool and "properties" in tool["input_schema"]:
        params = tool["input_schema"]["properties"]
        param_descriptions = []
        for param_name, param_info in params.items():
            param_desc = param_info.get("description", "")
            param_type = param_info.get("type", "")
            param_descriptions.append(f"{param_name} ({param_type}): {param_desc}")
        if param_descriptions:
            text_parts.append("Parameters: " + ", ".join(param_descriptions))
    return "\n".join(text_parts)
```

The name and description lines always appear. A `Parameters: ` line is added only when `input_schema` has properties, with comma-joined entries, and newlines join the lines. The resulting text is what gets embedded, meaning converted into a vector for similarity comparison.